**Keeping a TypeScript MCP server type-safe**

External data should be checked at runtime with Zod schemas, and complex type checks belong in type guard functions. Null safety is handled with `?.` (optional chaining) and `??` (nullish coalescing). Errors are always caught with try-catch, with the error's type checked properly. Proper types or `unknown` replace `any`, every data structure gets an interface, and tsconfig.json has strict mode switched on. These seven practices make up the TypeScript advice in the Node/TypeScript MCP Server Implementation Guide of Anthropic's mcp-builder skill (anthropics/skills), a guide written for existing projects on v1 of the MCP TypeScript SDK.